Coinbase saw five results with Claude, according to Anthropic's case study. The automation rate of its customer-facing chatbot increased, customer service handling time went down, and search relevance in its AI-powered help center improved significantly. Coinbase also gained the ability to handle thousands of messages per hour and to support several million users.